# How to start a statistics check on a paper in Claude.ai

Claude needs two things to test a published paper's numbers: the paper itself and the data behind it. These steps cover everything up to the first message.

**1. Collect both kinds of file.** Get the published manuscript, for example as a PDF, and its raw or supplementary data files, for example as XLSX. Both are required, because Claude reads the claims from the manuscript and recomputes them from the data.

**2. Attach them to the conversation.** Click the (+) button in the chat bar and browse to the files. Dragging the manuscript and data files into the chat box area does the same job.

**3. Say why you are looking at this paper.** One sentence is enough, such as "I'm considering citing this extensively" or "these results seem surprising and I want to understand them better."

**4. List what to extract and how to report it.** Name the kinds of values you want pulled from the text, ask for every analysis to be rerun, and ask for a three-part comparison on each claim:

```text
I'm considering citing this extensively. I've attached the published
manuscript and the supplementary data files.

Go through the paper systematically and pull out every p-value, mean,
standard error, sample size, and test result. Then run each analysis
yourself using the actual data.

For each claim, show me what the paper states, what you calculated
from the data, and whether the two match.
```

With that format, each reported figure appears beside its recalculated counterpart and a verdict, so you can go through the paper claim by claim.